**Finding out who asked for a click**

While debugging an invoice-entry workflow, Tomasz sees a click in his logs that he cannot account for. He wants to know whether the model requested it itself or whether something else did so for the model.

The answer is in the `caller` field. In the Claude Messages API, the tool use blocks of the `computer` toolset, which are the objects that carry individual tool calls, include `caller` with the type `ToolUseCaller`. Its description reads: "Which party invoked the tool call: the model directly, or a server tool on its behalf."

There are therefore two possible origins, a direct call by the model or a call made by a server tool acting for it. The field appears on blocks such as `ComputerLeftClickToolUseBlock`, `ComputerMouseMoveToolUseBlock` and `ComputerRightClickToolUseBlock`. Tomasz can record `caller` beside `id` and `name` for each call, and the log will then show the origin of every click.